A style guide or glossary that explicitly lists a company's terms gives the strongest support for them when Tribe AI's Brand Voice plugin for Claude Cowork scores a generated guideline, and such terms rate High. Without that listing, consistent use across templates and calls supports a pattern-based Medium rating. Terms seen in only one document, or inferred from the brand's personality, rate Low. The plugin's confidence scoring guide uses these three tiers for the Terminology section.